Automatic validation of Claude's response against your schema is the reason to prefer one SDK method when requesting structured outputs (schema-conforming JSON) from the Claude API. That method is `client.messages.parse()`, and it is the recommended route. The direct route also exists: a call to `messages.create()` asks for the response format by passing `output_config: {format: {...}}`.